**Taking a tool away from a conversation already under way**

Halfway through a long grant-writing project, a nonprofit's developer decides the drafting agent should lose its ability to search the web. She changes the agent, but the open project carries on searching, and she is reluctant to throw the work away and start over.

In Claude Managed Agents (beta), changing an agent affects new sessions only. An existing session is tightened by updating that session's own tools. Two conditions apply. First, the session has to be `idle` when the update is made. Second, the update overwrites the full `tools` array, so she sends the complete list she wants: the agent toolset without `web_search` enabled, plus every custom tool and MCP toolset the session should retain. An entry omitted from the array is removed from the session.